**Allow for this task**, offered in Claude Desktop on third-party (3P) 20.3155.0 or later, tells Claude to stop asking in a task about the same kind of change to designs and decks. Older releases limit it to the task's outputs folder. Before 20.10192.0, Claude asks about every change to a design or deck that uses a file from outside that folder, even after the user has made the choice. Before 20.12914.0, Claude asks ahead of each upload of a file from outside the outputs folder.